```text
Your credit balance is too low to access the Anthropic API. Please go to Plans & Billing to upgrade or purchase credits.
```

A Claude API request that comes back with this text was sent by an organization with no credits left to spend. For a Claude Console organization linked to a Max, Ultra, or Team plan, it signals an exhausted credit balance, which can be refilled by buying credits at `platform.claude.com/spending/billing`.